**My SQL is pretty rusty, and I'm also a bit nervous about accidentally changing something in a shared research dataset. Would either of those be a problem with the Helix GenoSphere plugin for Claude?**

Going by the Claude marketplace listing, neither should be. The listing describes the Helix GenoSphere plugin as "A read-only window into population-scale genomics, no SQL required." Read-only means that the plugin retrieves information from the Helix GenoSphere™ dataset and does not write to it, so your queries won't alter the data. As for SQL, you don't need to write any in order to use the plugin, since it brings the dataset directly into Claude for querying.